A subscriber who has already deleted the Claude mobile app can unsubscribe from Pro, Max, or Ultra by using the app store's own instructions. Which instructions apply depends on where the plan was bought. The Play Store resource "Cancel, pause, or change a subscription on Google Play" covers Claude for Android, while the App Store resource "If you want to cancel a subscription from Apple" covers Claude for iOS.